Tabletop role-playing groups use a campaign assistant that keeps one conversation going across many game nights and looks up lore on an external server. After the switch to Claude Opus 5.6, requests fail because the server is named `localhost:8080`. The developer has both brand-new campaigns and old ones to repair.

With the MCP connector, Claude Opus 5.6 rejects some server names, including that one, which contains a colon. How much to rename depends on the conversation.

For new conversations, the developer renames the server in two places: `mcp_servers` and `tools`. A short name such as `lore-db` works.

A running conversation needs a third change. Its history holds `mcp_tool_use` blocks, and the `server_name` of each block that is sent back must carry the new name too. That change edits earlier turns, so the developer might need to drop the failing blocks from those campaigns.